A request that omits a required field, uses an invalid enum value or breaks a business rule should receive `422 Unprocessable Entity` from a FHIR API. Only malformed JSON or the wrong `resourceType` calls for `400 Bad Request`. If the ETag sent in an If-Match header does not match, the right answer is `412 Precondition Failed` rather than 400, and a nonexistent resource produces `404 Not Found`. These choices are laid out by the fhir-developer-skill in Anthropic's Claude for Healthcare plugin (repository anthropics/healthcare).